**View memory files** lets an Owner of a Claude organization view, edit, and delete the memory notes that Claude Tag, the Claude app for Slack channels, keeps for a workspace or a channel. To reach it, go to **Claude's access > Channels**, open the workspace's page (or a channel's page, when that channel has memory of its own), and pick it from the **⋯** menu. The **Memory** tab of the **Activity** page opens the same files. Apart from this, anyone in a channel can ask Claude what it remembers there and have it correct or delete a note.